**It turned out we had never granted admin consent in Entra for Claude for Intune. I've granted it now. Can people just log in again?**

Have them reinstall first. Once admin consent is granted, ask employees to delete Claude for Intune, install it again, and then sign in. Missing Microsoft Entra admin consent is the less common of the two reasons people are signed out right after signing in; the more common one is that no Intune app-protection policy applies to them, so check that too. To confirm the consent, open Enterprise applications in the Microsoft Entra admin center, open "Claude for Intune (Public)," and select Permissions. The "Admin consent" tab should list "Microsoft Mobile Application Management."